An engineer who inherits a service sending `anthropic-version: 2023-06-01` is one version behind on the Claude API, and a service still on the initial release, `2023-01-01`, is two behind. Whenever it is possible, Anthropic advises using the most recent version, which is `2026-10-21`. The upgrade is laid out in a guide from Anthropic called "Migrating to API version 2026-10-21".